A program manager wants his weekly reporting to run almost on its own, and his first instinct is to write one enormous set of instructions covering every step. Kate Hostetler, Senior Product Marketing Manager at Miro, recommended a different shape in Anthropic's Q&A on Claude Cowork. "The best version starts by zooming out," she said: "you keep each piece clean and simple, then chain them, automating the thing that triggers the automation that triggers your deliverables." She offered this after describing two mistakes. One is overbuilding, which leaves skills that contradict each other or are too long or detailed for anyone to know what is in them. The other is never customizing Claude to the team. For the program manager, her advice means looking at the whole process first, building small pieces, and linking them so that one triggers the next.